`client.getMediaStream()` gives a usable stream in the Zoom Video SDK for Web only after the client has joined the session. Called before `await client.join(...)`, it returns undefined. The Zoom plugin's singleton hierarchy guide treats this as a critical timing rule and shows the wrong order beside the correct one:

```javascript
// WRONG - stream is undefined
const stream = client.getMediaStream();
await client.join(...);

// CORRECT - get stream after join
await client.join(...);
const stream = client.getMediaStream();
```